**Checklist after `NOT WIRED`**

After the self-test of `drop_block_probe.py` (the Python probe for preserved thinking on models such as Claude Fable 5.1) reports `NOT WIRED`, the check binding thinking blocks to earlier history did not run on the edited replay. Possible causes include:

- the wrong model id
- a platform without the controls
- a missing beta header
- a misspelled field
- a gateway or proxy between the harness and the Claude API that drops the `anthropic-beta` header or the `block_binding` field